**Can I switch advisor caching on once a conversation gets long?**

*My clever plan: start with `caching` off, flip it on after a couple of advisor calls, maybe off again near the end. Any catch?*

There are two. The `caching` field on the Claude API's beta advisor tool definition controls prompt caching of the advisor model's transcript, and switching it off and on within a conversation causes cache misses. Also, the field lives inside `tools`, so each flip edits the `tools` array. Such an edit can cause the next request to fail with a 400 error.

Decide at the start, for instance by whether you expect a long agent loop, and send the same `caching` setting for the entire conversation.